**My hosted Kubernetes comes from a smaller vendor, not AWS, Google or Azure. I assume Claude's federation needs vendor-specific support, so am I stuck?**

You aren't. Claude API Workload Identity Federation relies on something built into Kubernetes: the pod receives a projected service account token, and the cluster API server acts as the OIDC issuer. Every distribution uses that mechanism.

AWS EKS, Google Cloud GKE and Azure AKS each have their own guide, which shows where to find the provider-managed issuer URL. For any other distribution or managed provider, yours included, use the general Kubernetes setup and register the issuer URL that the cluster itself reports. Clusters running SPIRE are the exception, because their issuer is the SPIRE OIDC Discovery Provider.